**Thinking blocks with `"thinking": ""` look like junk. Safe to strip them before the next request?**

No, leave them in. When you continue a conversation on the Claude API, send thinking blocks back exactly as you received them, and that includes the ones with no text. An empty block still carries a signature, which is an encrypted copy of the full thinking that Claude can pick up in a later turn:

```json
{
  "type": "thinking",
  "thinking": "",
  "signature": "EosnCkYICxIMMb3LzNrMu..."
}
```

The text is blank only because it is hidden by default. In a tool loop the rule is firm: thinking blocks are required in the request that returns tool results to Claude.